**Where does extra context go mid-turn?**

*My tool ran and I noticed something Claude should know, unrelated to the tool's output. There's also a `web_fetch` call still pending in that response. How do I pass the hint along?*

Hold it until the turn finishes. When a Claude API response combines a pending server tool call (run by Anthropic) with a client tool call (run by you), the user message that follows must consist solely of `tool_result` blocks. Text on either side of them makes the request fail.

Do it in two steps. First, send the results alone with the same `tools`, which lets the API run the fetch and lets Claude continue. Then, once the turn completes, send your hint as a separate user message.